**Briefing: the GetSearchablePDF plugin**

GetSearchablePDF is a plugin listed in the Claude marketplace on claude.com, at https://claude.com/marketplace/plugins/getsearchablepdf. Superdocs made it, and the listing carries the label "Anthropic verified". Its one-line description reads: "Turn scanned PDFs and images into searchable PDFs with selectable, copyable text."

*What goes in.* The description names two kinds of input. The first is the scanned PDF, meaning a PDF whose pages are pictures of paper pages. The second is the image, meaning a picture file. In both cases a person can read the words by looking at them, but the words are stored as part of a picture.

*What comes out.* The result is a searchable PDF, a PDF in which a reader can look up a word or phrase. According to the listing, the text in that PDF can also be selected and copied. The output format is PDF for both kinds of input, so an image handed to GetSearchablePDF comes back as a searchable PDF.

*Who is named.* Two companies appear on the listing in different roles. Superdocs is credited as the maker, in the line "Made by Superdocs". Anthropic appears in the "Anthropic verified" mark shown with the plugin's name.